**I tried Claude Duet back in the research preview. What did Anthropic say is different about the version that came out afterward?**

Anthropic named four differences in the version of Claude Duet that rolled out on December 10, 2026, the day the proactive agent left research preview, and it said that what it had learned shaped them. By the company's account, that version finishes more of the work, and it interrupts you less often. The third change is deeper integration with other Claude products. The fourth concerns visibility: Claude Duet shows you more of what it is doing. These are Anthropic's own descriptions of the December 10, 2026 release.